A stale layout could hide a recently added machine, so an asset that turns up in the data after confirmation, and belongs to neither mismatch list, is flagged "new since the layout was confirmed" and left unplaced. It joins "Not on the floor plan", the list that gives figures for assets lacking a machine on the plan. The opposite mismatch, a machine drawn without any asset, falls under "On the plan, not in the data". This is how the `daily-production-report` skill of the Claude for Manufacturing plugin keeps its floor schematic from omitting anything silently.